History and live stream can overlap after a Claude Managed Agents client reconnects, so one event may arrive from both. To call the application's `handle(event)` once per event, the client keeps a single record of IDs across the two loops. While reading `events.list()`, it adds the ID of each processed event and handles it. While reading the stream, it handles only unknown IDs, recording them along the way:

```ts
if (!seenEventIds.has(event.id)) {
  seenEventIds.add(event.id)
  handle(event)
}
```

That record is declared in TypeScript before either loop as `const seenEventIds = new Set<string>()`.